**Why no long-lived cloud credential sits in the repository**

A repository that runs Claude Code GitHub Actions through a cloud provider does not store a long-lived cloud credential. Every workflow run instead receives cloud credentials that are short-lived. The mechanism is OpenID Connect (OIDC): GitHub issues an OIDC token to the workflow, the workflow authenticates with it, and the cloud provider exchanges it for credentials. This works on Amazon Bedrock, Google Cloud's Agent Platform, and Microsoft Foundry, once the cloud account is configured to trust the token.